**Our design team would like one pot of money to share each month instead of everybody watching a separate number. Can Claude Enterprise do that, and does it replace the personal limits?**

Claude Enterprise offers a pooled group budget, which gives a group a single shared monthly amount to draw from. It does not replace personal limits, though. The pool sits alongside each member's own spend limit, and usage counts against both at the same time.

A designer can therefore be stopped in two ways. Her own limit can run out, even while the pool still has money in it. Or every pooled budget she is able to use can run out, even while she is under her own limit. When a member can use more than one pooled budget, the pool-side stop comes only once all of them are exhausted.